**One type for four kinds of actor in Claude organization analytics**

Code that reads actors from the beta organization Analytics API of the Claude API has four alternative types to handle. The API actor is `BetaAnalyticsAPIActor`, the federated actor is `BetaAnalyticsFederatedActor`, the service account actor is `BetaAnalyticsServiceAccountActor`, and the user actor is `BetaAnalyticsReportUserActor`. All four are gathered under a single union, and the name of that union is `BetaAnalyticsActor`.

```
BetaAnalyticsActor = BetaAnalyticsReportUserActor or BetaAnalyticsServiceAccountActor or BetaAnalyticsFederatedActor or BetaAnalyticsAPIActor
```